Before shipping a command-line coding helper, Tomas wants to confirm that his second-chance logic really reached the backup model. His Python SDK loop calls the Claude API with `claude-haiku-5-5`, and then with `claude-sonnet-5-5` if the first response has `stop_reason: "refusal"`.

Two response fields answer his question. After the loop ends, he prints them:

```python
print(response.model, response.stop_reason)
```

In a run where Claude Haiku 5.5 declines and Claude Sonnet 5.5 answers, the line reads:

```text
claude-sonnet-5-5 end_turn
```

The first value is the model behind the final response, here the second entry in his list. The second value, `end_turn`, stands where `refusal` would appear had the last attempt also been declined. Tomas should store that model name with the conversation and use it for the turns that follow.